**After updating a key through the Claude API, where in the response do I find the user and workspace tied to it?**

Look at four fields of the `APIKey` object that Update API Key (`POST /v1/organizations/api_keys/{api_key_id}`) returns. Anthropic's example response shows them this way:

```json
{
  "created_by": {
    "id": "user_01WxYzAbCdEfGhJkMnPqRsTu",
    "type": "user"
  },
  "key_type": "user",
  "principal": {
    "type": "user_actor",
    "user_id": "user_01WxYzAbCdEfGhJkMnPqRsTu"
  },
  "scope": {
    "type": "workspace",
    "workspace_id": "wrkspc_01AbCdEfGhJkLmNpQrStUvWx"
  }
}
```

In this example, `created_by` pairs a `user_`-prefixed `id` with the type `"user"`, and `key_type` is also `"user"`. The `principal` object has the type `"user_actor"` plus a `user_id`. Workspace information sits in `scope`, whose type is `"workspace"` and whose `workspace_id` begins with `wrkspc_`.